**Q: What exactly is a "session" in a self-hosted Agent Proxy setup, and are its queue and transcript kept on our side?**

A session is the Claude Code process that does the work. It runs as the runner's user, where the runner is the pod, VM, or container that took the session and checked out its repository. When the session makes requests to your services, the Agent Proxy adds those services' credentials to the requests.

As for the queue and transcript, Anthropic has both, even though the proxy runs in your network. The transcript records what Claude reads and writes, and it travels from the proxy to Anthropic with the session's API calls.